**Q: I put `graph_cloud` in our Claude Outlook manifest. My guess is the Excel/Word/PowerPoint manifest needs it as well. Correct? Anything else the build will check?**

Correct. `graph_cloud`, the key that selects the national cloud, also governs the Entra SSO authority for Word, Excel and PowerPoint, which share the auth path, so add it to the `office` manifest whenever you set it.

As for checks, `build-manifest.mjs` in the claude-for-msft-365-install plugin enforces the same rules the Claude Office add-in applies at load. A value it doesn't recognize is a hard error. Any value other than `global` requires `graph_client_id`, the ID of your own Entra app; without one, sign-in fails with an opaque AADSTS700016 error.